Exponential backoff has been running all night in a food delivery app's internal tooling, retrying a `503` each time it tries to add a plugin for Claude in Slack. The company's Claude organization stores its data outside the US.

Waiting won't clear this. In the Claude Tag API, a beta for Claude Enterprise organizations only, a request that adds to a Claude Tag Bundle returns `503` on every try for an organization with data stored outside the US. The tool should stop retrying.

A different restriction covers organizations that aren't enabled to run Claude's sessions in the cloud, where an add can return `403` `remote_sessions_not_enabled`. Both kinds of organization may send requests that only remove, but might be unable to add the items back. A restricted compliance configuration or a customer-managed encryption key (CMEK) restriction would take precedence. The Anthropic account team can explain the options.